**From 50 reported tokens to 100,050 processed**

A cached Claude API request returns `input_tokens` of 50, `cache_creation_input_tokens` of 0 and `cache_read_input_tokens` of 100,000. How much input was actually processed? The 50 tokens are only the user message that follows the cache breakpoint, while 100,000 tokens came from the prompt cache and none were newly written. Adding the three values gives 100,050. The general rule for the total input tokens is:

```text
total_input_tokens = cache_read_input_tokens + cache_creation_input_tokens + input_tokens
```